One login with the credentials already used for email, Slack and other work tools can be enough for an employee to reach every approved Model Context Protocol (MCP) server. After that single authentication, the company's identity provider supplies the tokens, so the employee is not prompted to authorize each server separately. Access covers only servers that are approved. This single sign-on behavior belongs to MCP's Enterprise-Managed Authorization extension.